A hospital study coordinator is preparing to test a new piece of equipment on volunteers. She needs to learn how risky the regulator considers it, and she would like official direction on designing the study.

Under the category "IDE/Clinical", the device resource table of the Clinical Trial Protocol skill, a Claude Code skill in Anthropic's anthropics/healthcare repository, lists two resources. The regulation 21 CFR 812 is used for determining SR/NSR status, meaning significant risk or non-significant risk. The FDA's Clinical Trials Overview page is used for trial design guidance, at https://www.fda.gov/medical-devices/device-advice-comprehensive-regulatory-assistance/clinical-trials-and-human-subject-protection.

The status matters because, according to the skill, an SR device requires FDA IDE approval plus IRB approval, while an NSR device needs IRB approval only. The skill's output is preliminary and is not an official FDA or IRB determination.